**"File is covered by a Read deny rule" in Claude Code**

This error appears when Claude calls the Edit or Write tool on a path that a `Read` deny rule matches, including to create a new file there. Claude Code refuses the call before any file access, because both tools change content that Claude has to be able to read back. `Read` deny rules don't cover NotebookEdit. Write has been covered since v2.1.228.

```text
File is covered by a Read deny rule in your permission settings and cannot be edited.
```

For the Write tool, the message ends `and cannot be written`.